**Connect tokens section and Tunnels page as status signals**

The **Connect tokens** section and the **Tunnels** page in claude.ai each tell a Claude Enterprise Owner something about MCP tunnels. A tunnel's page that has no **Connect tokens** section belongs to a tunnel from the research preview, so follow the upgrade from research preview. A **Tunnels** page that allows only archiving and revoking is expected when the organization has lost the use of tunnels.